**Q: To migrate gradually, can I list both the old computer tool and the new computer toolset in one Claude API call?**

No. The computer toolset, `computer_toolset_20260801`, and the earlier `computer_20251124` tool can't share a request. Each request has to use one form or the other.

That choice affects your agent loop as well as the `tools` entry. With `computer_20251124`, the tool is named `computer` and the action is in `input.action`. With the toolset, each `tool_use` block is named after a member tool such as `screenshot` or `left_click` and carries `"toolset_name": "computer"`. If your codebase supports both during a migration, select the form when you build the request, and pick one that the target model and platform accept.